Philip Borge and Michael Sakowski are the co-founders of Crunched, an AI Excel analyst built on Claude, and Borge is its CEO. They built the product after spending 10,000+ hours in Excel at McKinsey's private equity practice. "Excel modeling is too slow and too error-prone," Borge said in Anthropic's case study, adding that the founders were solving their own problem. Crunched's backers include First Round Capital, Y Combinator, 20VC and others.